Midway through a refactor, Joon's Claude Code mod sets a new look for messages in the Desktop app's Code tab. Claude has just asked permission to run a command, and the dialog is still up. The conversation looks the same as before, and Joon starts hunting for a bug in his JavaScript.

No code change is needed. A mod is a plugin that styles messages by calling `$.theme.set` with a `style` object, which requires Claude Code v2.1.329 or later in the Code tab. A new style waits while a permission prompt or a question from Claude is on screen. Once Joon answers the prompt, the style appears.

The prompt itself won't take on the new look, since permission prompts and the questions Claude asks in a dialog keep the app's own appearance. The terminal, the VS Code extension, and the mobile app show messages without the style.